Some operations on a Claude Managed Agents environment produce no webhook at all. An update that leaves every field as it was is silent, because `environment.updated` needs a real change to one field or more. Archiving an environment a second time is silent too, so `environment.archived` marks only the move into the archived state. Deletion is always reported as `environment.deleted`, even if archival came first. Creation is reported as `environment.created`.